**Troubleshooting: is my Bedrock, Vertex AI or Foundry traffic really attributed?**

*Situation.* Your service sends Claude requests through Amazon Bedrock, Vertex AI or Microsoft Foundry and includes a user profile ID, the `uprof_` identifier that ties a request to one end customer. The calls succeed, and you want to know whether the setup is right.

*Success is not evidence on Bedrock or Vertex AI.* On those two platforms a successful response doesn't confirm that the ID matches a profile. A normal reply from the model says nothing about whether the value you sent was correct, so work through the setup directly.

*Check where the ID came from.* It should be the value returned when the profile was created and then stored on your customer record. Profiles for these platforms are created in a Claude API organization. For Bedrock and Vertex AI, an organization on Claude Platform on AWS is valid as well; for Foundry, use a Claude API organization.

*Check the link.* The cloud side must be linked to the organization that holds the profiles, and this comes before sending any ID. Confirm that you linked the AWS account (Bedrock), the Google Cloud project (Vertex AI) or the organization holding the Foundry resource (Foundry).

*Check Foundry hosting.* Only Foundry deployments hosted on Anthropic are covered by user profile attribution.

*Check how the ID is sent.* The usual carrier is the `anthropic-user-profile-id` header. Amazon Bedrock differs: the ID goes in a top-level `user_profile_id` body field, and only on the models and endpoints that take it. Elsewhere on Bedrock the field can return a 400.